"Fifty cases at a few seconds each, so five minutes a round," says the lead of a crossword-clue generator built on Claude. Her draft budget also counts nothing but the eval runs.

Two corrections apply when planning an eval hill-climb, the cycle of running a fixed eval, reading the failures, changing the app and running again. First, the wall-clock time of a pass is measured, not estimated: she times a real run from end to end and scales that figure up. Second, every round includes analysis turns, in which transcripts are read and the next change is proposed. The budget carries a rough allowance for those turns. A rough figure is enough because they are typically small relative to the eval itself.